**Q: Subagent in Claude Code, no `effort` field, no effort parameter passed. What level does it run at?**

For a subagent that isn't a fork, a forked skill, or an agent-team teammate, Claude Code uses the first of these that applies:

1. The level in the `CLAUDE_CODE_EFFORT_LEVEL` environment variable, if you set it.
2. The `effort` set for the subagent that spawned it, or a level set only for the current turn, such as a skill's `effort`.
3. The level in the `CLAUDE_CODE_SUBAGENT_EFFORT` environment variable, if you set it.

So `CLAUDE_CODE_SUBAGENT_EFFORT` comes last among the three. When none applies, a subagent on the main conversation's model runs at the session level from `/effort` or `--effort`; that level doesn't apply on another model.